`design-space-explore`, the skill in Anthropic's Claude for Manufacturing plugin that generates CAD variants in Autodesk Fusion, has a confirmation step before it runs a single variant. It shows the user how many variants would result and waits for a yes. The plugin's README gives the reason: a live CAD connection makes 3,000 variants as easily as 30. All variants, including the ones that failed to regenerate, are output in the shape that the companion skill `trade-study-report` reads.